Two sibling products at a legal-research publisher both want newcomers to register while adding their connectors in Claude. The case-search product already has Claude login plus a separate app for Linked billing. The citation checker has no Claude login at all. Which OAuth app in the Claude Console should each use?

For sign-up from a connector, part of the signing in with Claude beta, the first case that fits decides. A product that already supports signing in with Claude opens that app, even when a separate Linked billing app exists, so case search uses its login app. Otherwise, the developer creates an app that is a confidential client, which is the citation checker's path.

Reusing the login app matters because each app gives a person a different identifier (`sub`), and two apps can lead to two accounts.